Seven Zoom APIs for viewing workspace reservation information share one non-admin classic OAuth scope. They let an app list workspaces, get a workspace's reservations, get one reservation by reservationId, get a desk assignment, get a location's hot desk usage, list workspace additional information with a time range, and get a workspace location floor map. The Zoom plugin for Claude in anthropics/knowledge-work-plugins records that scope in its classic scopes reference as `workspace:read`.